`extraKnownMarketplaces`, the Claude Code key that registers plugin marketplaces, is accepted in all four settings files: user (`~/.claude/settings.json`), project (`.claude/settings.json`), local (`.claude/settings.local.json`) and managed. The two repository files carry a condition. Claude Code honors entries in `.claude/settings.json` or `.claude/settings.local.json` only after you accept the workspace trust dialog for that folder. Until then it ignores them and shows no message, and this includes a `-p` run in the untrusted folder.